`design_project_statement_accepted` is an activity type in the Compliance API feed at `GET /v1/compliance/activities`. It applies to HIPAA organizations: it records that a member was shown a statement about moving Claude Design projects to claude.ai artifacts and then chose to move them. The `action` field holds what the member chose to do, and it takes one of two values, "move" or "unspecified". An excerpt with other fields omitted:

```json
{
  "type": "design_project_statement_accepted",
  "action": "move"
}
```